# Defining custom tools for a Claude API agent

A custom tool on the Claude API is described by a dictionary with three keys. `name` identifies the tool, `description` explains what it does, and `input_schema` lays out the arguments as an object schema. A request receives a list of these dictionaries in its `tools` parameter.

```python
{
    "name": "get_policy",
    "description": "Retrieve the policy bound to a claim.",
    "input_schema": {
        "type": "object",
        "properties": {"claim_id": {"type": "string", "description": "Claim ID"}},
        "required": ["claim_id"],
    },
}
```

The Claude Cookbook's Cost Optimization guide (August 9, 2026) needs 12 of these for its insurance claims agent. Eight are investigation actions: `get_claim`, `get_policy`, `get_customer_history`, `lookup_repair_estimate`, `check_fraud_signals`, `get_damage_photos`, `calculate_payout` and `request_docs`. The other four record a final verdict: `approve_claim`, `deny_claim`, `route_to_supervisor` and `refer_to_siu`.

Rather than write each schema by hand, the guide generates them with a small Python helper. It receives a dict that maps parameter names to descriptions, types each parameter as a string, and marks all of them as required.

```python
def _tool(name, description, params):
    return {
        "name": name,
        "description": description,
        "input_schema": {
            "type": "object",
            "properties": {k: {"type": "string", "description": v} for k, v in params.items()},
            "required": list(params),
        },
    }
```

Two of the verdict tools take identical inputs, a `claim_id` and a `reason`, and both pass a claim onward. Their descriptions therefore carry the exact conditions that separate them. The text for `route_to_supervisor` cites a fraud-indicator score in the 3-5 band or a payment above the adjuster's authority. The text for `refer_to_siu`, which files a referral to the fraud unit (SIU), cites a score of 6 or higher or any mandatory trigger in Section 5.2 of the insurer's underwriting manual.